**Q: I've done disclosure work for years and like to confirm scope first. For the Claude Security plugin, I assume a flaw in one of its hooks or agent definitions counts, and not only its scripts?**

Your assumption is right. Under the security policy of the Claude Security plugin for Claude Code, the scope for a security report is a vulnerability in the plugin's own code. The policy lists five parts of that code: the plugin's scripts, its workflow, its skills, its agent definitions and its hooks. A vulnerability in any of them is in scope. Such reports go privately through Anthropic's responsible disclosure program, described at https://www.anthropic.com/responsible-disclosure-policy.